**Reference: tools in the PocketSmith Complete Access connector**

PocketSmith Complete Access is a connector in the Claude marketplace for PocketSmith, a personal finance software. Through it Claude gets full secure access to a user's live PocketSmith data. The user can then search and categorise transactions, track budgets, analyse spending trends, forecast net worth and monitor cashflow in plain language. The tools named in its listing can be sorted by purpose.

**Analysis and forecasting**

These include `cash_flow_forecast`, `forecast_accuracy`, `financial_health_snapshot`, `find_recurring_expenses`, `get_budget` and `get_budget_summary`. Predictions of future cashflow and net worth come from PocketSmith's forecasting engine, which the connector uses when a user plans ahead.

**Retrieving records**

Besides the two budget tools above, the listed tools whose names begin with `get_` include `get_account`, `get_attachment` and `get_category`.

**Creating records**

Seven listed names begin with `create_`: `create_account`, `create_attachment`, `create_category`, `create_category_rule`, `create_event`, `create_institution` and `create_transaction`.

**Deleting records**

Another seven begin with `delete_`: `delete_account`, `delete_attachment`, `delete_category`, `delete_event`, `delete_forecast_cache`, `delete_institution` and `delete_transaction`.

**Assigning**

One more tool that changes data is `assign_transaction_attachment`.

Six record types therefore have both a create tool and a delete tool: accounts, attachments, categories, events, institutions and transactions. Events matter for planning, since PocketSmith says the connector lets users manage the budget events that map out their future.